**A teammate deleted our Linked billing app this morning. Will the tokens we already hold keep working until they run out?**

They won't. Deleting a Linked billing app (Claude Platform OAuth, beta) revokes every OAuth token, stops the client ID from working, and causes requests that bill a customer to be refused. The deletion can't be undone.

To offer Linked billing again, create a new app. It gets a new client ID and starts in testing, where only its test users can link. Each customer has to link the new app, because the deletion unlinked them all. The monthly spend caps that customers set on the old app don't carry over to the new one.